Once a week, a team using Anthropic's oncall-kit gets a handoff covering the previous seven days, posted by Claude in its channel. The content comes from the handoff skill in the repo; the standing instruction only sets the time and place, with Monday at 8am in the team's timezone as the template's placeholder. That instruction is the kit's read-only routine 1, the weekly handoff:

```
@Claude every {{Monday at 8am {{TZ}}}}, run the handoff skill from the repo
for the past week and post the result here.
```